An IT administrator at a veterinary clinic group is sorting out how staff use Claude. Two receptionists are on Claude Free, a vet has Claude Pro, and a contractor builds a scheduling tool on the Claude API. She had listed all of it on one line as "Claude."

Anthropic separates its offerings into two categories, so her inventory needs two lines. Commercial products include Claude for Work and the Claude API. Consumer products include Claude Free and Claude Pro. The receptionists and the vet are using consumer products, and the contractor's Claude API work falls on the commercial side. The category determines which guidance she reads: Anthropic's explanation of its Data Processing Addendum (DPA), which is incorporated into the Commercial Terms of Service, covers commercial products, and consumer products are addressed separately.